**Q: My assumption is that Claude Code takes a new dataset and jumps straight to coding a signal, leaving data hygiene to us. Correct?**

No. In the signal-exploration workflow described in Anthropic's guide "The AI Investment Firm", the data inspection comes first. At the start of a session, Claude checks a new dataset for gaps, survivorship, and point-in-time integrity. After that, it explores feature-engineering ideas, codes the signal, writes the data-quality checks, and runs the backtest on historical data. It finishes by reporting Sharpe, drawdown, and turnover in the tear sheet, the summary of the backtest's results. Data quality therefore appears twice in the guide's sequence: once in the opening check of the dataset and again in the checks that Claude writes.